# How to Upload a Skill to the Claude API with curl

A Skill on the Claude API is created from files that you upload. The Create Skill endpoint, `POST /v1/skills`, receives those files, creates the new Skill and answers with a Skill object that describes it.

**Step 1: Arrange the files.** Put everything that belongs to the Skill in one top-level directory. A file named SKILL.md has to sit at the root of that directory. A SKILL.md placed only in a subfolder does not meet the rule, and neither does an upload spread over two top-level directories.

**Step 2: Use form-data.** The body of this request is form-data, so the content type is `multipart/form-data`. The files travel in a parameter named `files[]`, which is an array of files. The square brackets are part of the name.

**Step 3: Send the request.**

```bash
curl https://api.anthropic.com/v1/skills \
    -H 'Content-Type: multipart/form-data' \
    -H 'anthropic-version: 2026-10-21' \
    -H "Authorization: Bearer $ANTHROPIC_API_KEY" \
    -F 'files[]=@/path/to/file'
```

Here the API key is passed as a bearer token. The endpoint also accepts two optional string headers, `anthropic-version` and `anthropic-workspace-id`. The command above sets the first to `2026-10-21` and leaves the second out.

**Step 4: Read the response.** The example 200 response for this command looks like this:

```json
{
  "id": "skill_01JAbcdefghijklmnopqrstuvw",
  "created_at": "2024-10-30T23:58:27.427722Z",
  "display_name": "display_name",
  "latest_version_id": "latest_version_id",
  "source": {
    "type": "custom"
  },
  "type": "skill",
  "updated_at": "2024-10-30T23:58:27.427722Z"
}
```

In this example `source.type` is `"custom"`, the value for a Skill that the platform user authored and that is private to their workspace.